`.list()`, `.delete(String fileId)`, `.download(String fileId)` and `.retrieveMetadata(String fileId)` sit beside `upload` on `client.files()`, the Claude Files API accessor in the Anthropic Java SDK. The last three take a file ID as a `String`, such as the value of `id()` on the `FileMetadata` from an upload. `.list()` takes no file ID. All are used without a beta header on SDK 2.56.0 or later.

```java
client.files().list();
client.files().retrieveMetadata(meta.id());
client.files().delete(meta.id());
```